A meal-kit supplier uses Claude to answer delivery questions, and orders are climbing each quarter. The product lead wonders whether throughput and the monthly spending ceiling on Claude Platform on AWS are two separate dials, and whether either will ever rise without somebody filing paperwork.

The two are bundled. Claude Platform on AWS arranges organizations in usage tiers, which are fixed steps. Every tier combines a set of rate limits with a monthly spend cap, the most an organization can use in a calendar month. When an organization moves up a tier, its rate limits and its spend cap both increase.

Movement can happen without a request. As an organization accumulates a history of paid AWS Marketplace invoices, it can be moved to a higher usage tier automatically. If the supplier needs the step sooner, an Admin can ask for a higher tier with **Request higher limits** in the Claude Console.